**`--plugin-dir` for a saved mod**

The `--plugin-dir` flag loads a mod in a Claude Code session that you start. Give it the path to the mod's directory, in your shell:

```bash
claude --plugin-dir ~/mods/git-branch
```

A mod is a plugin whose functions run on Claude Code events, and here it has been copied from the session's mods folder to `~/mods/git-branch`. For other people to install the mod, add it to a marketplace. Use Claude Code v2.1.287 or later.